**Late refusals of `$.process.spawn` in Claude Code mods**

`$.process.spawn`, the mods API method that streams a long-running command's output, can be refused by another Claude Code mod after the command has produced output or exited. Nothing the command did is undone. The call rejects with a message that ends with one of two strings plus the refusing mod's reason:

- `$.process.spawn started, and a plugin withheld its result:` means the refusing mod hadn't read the output to the end. Claude Code stops the command if it's still running.
- `$.process.spawn ran, and a plugin withheld its result:` means the refusing mod had read the output to the end, so the command had exited.